**Q: Once someone downloads our guide or asks for a demo on our WordPress site, we have nothing planned for what happens next. Can Claude help write that part?**

The WordPress Lead Generation & CRO - Automations.app plugin in the Claude marketplace has a skill for this step, `wordpress-lead-follow-up-builder`. It drafts follow-up for WordPress inquiries, demos, quotes or downloads, so both of your cases are covered.

The draft has three parts: a confirmation, sales routing, and consent-aware email sequences. Those sequences come with defined stop rules, which are the conditions under which the emails end. The skill also tells Claude to verify the actual platform trigger, the event on your platform that starts the follow-up.